# Troubleshooting: List Message Batches

These entries cover `GET /v1/messages/batches`, the Claude API endpoint (beta reference) that lists the Message Batches in a Workspace.

## The call fails with HTTP 400

Read the response body and look at `error.details.error_code`. Two codes are defined for this endpoint, and both come with status 400:

- `claude_code_key_creator_not_member`
- `organization_on_hold`

Since they share a status, the status line alone cannot tell you which one occurred. The endpoint can also return the general HTTP errors that apply to any method of the Claude API, so a failure is not always one of these two.

## You are unsure which headers the endpoint accepts

Three headers are defined as optional. `anthropic-version` takes a string, for example `2026-10-21`. `anthropic-workspace-id` also takes a string. `anthropic-beta` takes an array of `AnthropicBeta` values. Compare the spelling of the names in your request with these.

## Only 20 batches come back

Twenty is the default page size, so this is expected when no `limit` query parameter is sent. Raise `limit` as far as `1000` to get larger pages; the minimum is `1`. Then check `has_more` in the response. A value of `true` means more results remain in the page direction that you requested.

## An older batch seems to be missing

The list is ordered with the most recently created batches first. A batch created earlier than those on the first page sits on a later page, which you reach by sending the response's `last_id` as the `after_id` query parameter.